**A top-level `bin/` directory and claude.ai or Cowork**

A top-level `bin/` directory gives a plugin executables that Claude can run as bare commands in Claude Code, but it limits where the plugin installs. claude.ai and Cowork don't install a plugin that has this directory. Distribution through claude.ai organization settings makes no exception: a plugin delivered that way isn't installed on claude.ai or in Cowork either if `bin/` sits at its top level.